**`search_result` content: text, with images kept outside**

The `search_result` block in the Claude API wraps citable material under a `source` and `title`, and its `content` array supports text alone. Images and other media are not supported inside it. That restriction applies to the block's interior only. In a Messages API user message, an image can be its own block placed beside the search results. A tool result offers no such option, because once it contains a `search_result`, all of its blocks must be `search_result` blocks.